The FreshBooks connector for Claude includes five accounting report tools, all prefixed `accounting-reports__`:

- `accounting-reports__get_balance_sheet_report`
- `accounting-reports__get_general_ledger_report`
- `accounting-reports__get_profit_and_loss_report`
- `accounting-reports__get_revenue_by_client_report`
- `accounting-reports__get_trial_balance_report`

Going by their names, they cover the balance sheet, general ledger, profit and loss, revenue by client and trial balance. The connector is read-only and draws its answers from the user's FreshBooks account.